A calendar assistant on Claude Mythos 5.1 tidies what the model returns before saving it. It trims whitespace from reply text, and it rewrites tool arguments, for example turning a duration string into a number so the scheduling function accepts it. The tidied versions are what go back in the next request.

That can break preserved thinking, the Claude Mythos 5.1 check that compares each `thinking` block with the conversation that produced it. The app should persist the `messages` array exactly as it was sent to the Claude API and the assistant content exactly as it was received. In particular, `tool_use.input`, the arguments of a tool call, is echoed as the API produced it, and text blocks go back untrimmed.

The scheduling function can still get clean arguments. The app keeps a normalized copy of `tool_use.input` for its own execution and sends the original in the history.